**`managed_settings.settings_truncated`**

`managed_settings.settings_truncated` accompanies `managed_settings.settings`, the redacted settings string that `OTEL_LOG_MANAGED_SETTINGS=1` adds to Claude Code's `claude_code.managed_settings_resolved` OpenTelemetry event (v2.1.274 or later). It is `true` when Claude Code cut the settings string at its 8 KB UTF-8 limit and `false` otherwise. The attribute is emitted as a Boolean, not a string, and appears whenever `managed_settings.settings` is present. A value that was cut isn't valid JSON.